**Our store has piles of versions. Must I pull them all and filter client-side to see what one session changed yesterday?**

No, the list endpoint filters for you. Memory versions in a Claude Managed Agents memory store (public beta) are the immutable snapshots created on each mutation, and listing them accepts these filters: `memory_id`, `operation`, `session_id`, `api_key_id`, `created_at_gte` and `created_at_lte`. For your case, use `session_id` for the session and the two `created_at` bounds for the date range.

Results arrive newest-first and paginated. By default each item is metadata-only, so pass `view="full"` when you need `content` included. In the Python SDK:

```python
for v in client.beta.memory_stores.memory_versions.list(
    store.id, session_id=session_id, view="full"
):
    print(v.id, v.operation, v.content)
```